**Q: One of our agents suddenly started favoring different tools, but no alert fired. Safe to ignore, right?**

No. Anthropic's Zero Trust for AI Agents guide says an agent that suddenly favors different tools, or produces outputs with changed characteristics, warrants investigation even if no single action triggers an alert. The guide calls the measure behavioral conformance, which tracks whether agent actions align with intended policies and expected patterns. You establish behavioral baselines during controlled deployment and then measure drift from them over time. The key indicators it lists include tool usage patterns, output characteristics, and decision distributions, and the change you noticed falls under the first.